**`allowManagedPermissionRulesOnly` in Claude Code**

`allowManagedPermissionRulesOnly` is a key for Claude Code managed settings, the policy an organization deploys to its developers' machines. When set to `true`, it limits which permission rules apply from four places: user settings files, project settings files, local settings files, and `--allowedTools`. The key sits at the top level of the JSON, outside the `permissions` object.

```json
{
  "allowManagedPermissionRulesOnly": true
}
```